**Q: I assumed the Google-managed version of Claude on Google Cloud only offers on-demand compaction for the newest 5.x models. We're on Sonnet 4.6. Are we out of luck?**

No, Claude Sonnet 4.6 is supported. On-demand compaction, in which a request with the `compaction` parameter returns a conversation summary, is in beta through the Messages API on Claude Models on Google Cloud (Google managed), and it covers several 4.x models.

The Sonnet models are Claude Sonnet 5.6, 5.5, 5 and 4.6. The Opus models are Claude Opus 5.6, 5.5, 5, 4.8, 4.7 and 4.6. Claude Fable 5.2, 5.1 and 5 are included, as are Claude Mythos 5.2, 5.1 and 5, and Claude Haiku 5.5. Enable the beta with the `compact-2026-09-04` header.